# Decision guide: cloud session or local session in Claude Code?

Claude Code offers local sessions, which run in Claude Desktop, your terminal or your IDE, and cloud sessions, which run on cloud infrastructure against your GitHub repositories. Neither one covers every case. Some tasks fit asynchronous work in the cloud, and others are best kept local. The questions below help sort a task.

**Do you need to steer each step?** Local work in a terminal or editor usually proceeds turn by turn: request, wait, review, request again. You get close control and give up your attention for the duration. Choose a local session when you expect frequent course correction, when the requirements are still unclear, or when you have uncommitted changes in your local repository.

**Is the repository on your machine?** A cloud session can take on any GitHub repository you have access to, with no local clone and no development environment to set up. That favors the cloud for a project you contribute to only now and then, or a codebase you are still getting to know.

**Are there several independent jobs?** Cloud tasks can run side by side, on different issues or on different repositories, since each has its own isolated environment. Every task advances independently and ends in its own pull request. Two or more tasks may even target the same repository at once, which suits working through a bug backlog.

**Can you describe the task exactly?** A well-defined task with clear requirements can be started in the cloud and reviewed when it is complete.